# Troubleshooting: "Background sessions still running will stop in about a minute"

**Applies to:** Claude Code agent view (research preview), the screen opened with `claude agents`.

**Symptom.** As agent view exits, it prints:

```text
Background sessions still running will stop in about a minute. Run 'claude agents' to keep them.
```

**Cause.** No supervisor is running. The supervisor is the background service that keeps background sessions working after you close agent view or your terminal.

**Fix within the minute.** Run this in your shell to start a new supervisor, which keeps the sessions running:

```bash
claude agents
```

**Fix after the minute.** The sessions have stopped by then, but their saved conversations are still on disk. Attach to a session or send it a reply, and it restarts from its saved conversation.

**Checking the supervisor.** You can see the supervisor's condition without opening any files:

```bash
claude daemon status
```

The output says whether the supervisor is reachable and gives its process ID, its version, the socket directory, and the number of live background sessions.

**A related warning.** `claude daemon status` also warns when the running supervisor and the `claude` command you invoked are on different versions. This mismatch occurs after an update that the supervisor hasn't restarted into yet. The warning prints both versions and tells you to pick up the new one with:

```bash
claude daemon stop --any
```